**Briefing: the Riskified Beacon Integration plugin for Claude Code**

Riskified Beacon Integration is a plugin listed in the Claude marketplace on claude.com, at the address https://claude.com/marketplace/plugins/riskified-beacon-integration. It supplies Riskified developer tools, and the product that those tools are meant for is Claude Code.

The listing sums up the plugin in one line: "Riskified developer tools for Claude Code — automates beacon fraud-detection integration into merchant storefronts". Three points follow from that description. The thing being integrated is Riskified's beacon fraud detection. The place where it is integrated is a merchant's storefront. The plugin's part, by the listing's account, is to automate that integration work.

Under the heading "What's included", the listing names a single item and labels it a command:

```
/beacon-integrate
```

The name of the command differs from the name of the plugin. The plugin is called Riskified Beacon Integration, while the command that it includes is written in lowercase, begins with a slash, and joins "beacon" and "integrate" with a hyphen. The listing page also carries an "Add to Claude" link, which opens in a new tab.